# Troubleshooting: incomplete results from `GET /v1/compliance/organizations`

These entries cover the List organizations endpoint of Anthropic's Compliance API.

## A recently created organization isn't in the response

Check the `has_more` field, which reports whether records remain beyond the current result set. The endpoint sorts by creation date in ascending order, putting the oldest organizations at the front. When the list spans several pages, the newest organizations are therefore the ones that a single request leaves out. Send the response's `next_page` token as the `page` query parameter and continue until `has_more` is false.

## You want more than 1000 organizations in one call

The `limit` query parameter cannot do that. Its maximum is 1000, and 1000 is also what you get when you omit it. Any list longer than that takes more than one request.

## Pages are smaller than expected

Look at the `limit` value that your client sends. The parameter is optional and sets the maximum number of results per response, with an allowed range of 1 to 1000. Raise it, or remove it to return to the default of 1000.

## Code that reads the page token has stopped working

A token such as `cGFnZV90b2tlbl9leGFtcGxlXzE3MzQ1Njc4OTA=` may look decodable, but the `page` value is opaque. Clients should make no attempt to parse it or interpret what it contains, because the format may change without notice. Remove any step that decodes the token or extracts values from it. The `page` parameter should carry the string exactly as it came from a previous response's `next_page` field.